Six tasks each have a dedicated skill in one Claude marketplace plugin. Mapping access is handled by `bigid-access-graph`, and building assessment templates by `bigid-create-assessment-template`. Jira ticketing falls to `bigid-create-jira-tickets-for-policy-violations`, while compliance evidence reports come from `bigid-regulations-and-frameworks`. Security case triage uses `bigid-security-posture`, and triage scoped to AI risk uses `bigid-shadowai-and-ai-risk`. All six are listed as part of the BigID plugin for Claude.